Validating hooks.json and testing hook scripts are tasks that Claude Code plugin developers repeat often. A hooks skill can cover them with the utilities `scripts/validate-hook-schema.sh` and `scripts/test-hook.sh`, and it can keep its main SKILL.md file from bloating by placing detailed hook patterns in `references/patterns.md`. This analysis is the plugin-specific example that the skill-development skill, part of plugin-dev in anthropics/claude-plugins-official, gives for planning a skill's reusable contents.